Turning on async tools in Claude Managed Agents is done while creating the session, in the same request that names the agent and the environment. The Anthropic Go SDK represents "enabled" as a union variant holding an empty struct: `OfEnabled` receives `&anthropic.BetaManagedAgentsSessionAsyncToolsEnabledParams{}`. That union is assigned to the `AsyncTools` field of `anthropic.BetaSessionNewParams`.

```go
session, err := client.Beta.Sessions.New(ctx, anthropic.BetaSessionNewParams{
    Agent:         anthropic.BetaSessionNewParamsAgentUnion{OfString: anthropic.String(agent.ID)},
    EnvironmentID: environment.ID,
    AsyncTools: anthropic.BetaManagedAgentsSessionAsyncToolsParamsUnion{
        OfEnabled: &anthropic.BetaManagedAgentsSessionAsyncToolsEnabledParams{},
    },
})
```